Card declines and webhook lag are the kinds of failure a payments on-call deals with, while test failures and merge-queue trouble belong to a CI on-call. To fit Anthropic's On-Call Kit to a payments rotation, the README says the team would swap `test-failures.md` and `merge-queue.md` for `card-declines.md` and `webhook-lag.md`. Any adopting team is expected to make the same kind of substitution, and the files to replace live in the kit's failure-class folder, `skills/triage/references/`.